The subclasses of `Anthropic\Core\Exceptions\APIException` cover two kinds of failure in the Anthropic PHP SDK: being unable to connect to the Claude API, and receiving a 4xx or 5xx error response. When a connection fails or times out, `getPrevious()` on the `Anthropic\Core\Exceptions\APIConnectionException` returns the underlying exception that explains why. The method returns `null` if no such exception exists, so code should allow for that.

```php
use Anthropic\Messages\Model;

try {
    $message = $client->messages->create(
        maxTokens: 1024,
        messages: [['role' => 'user', 'content' => 'Hello, Claude']],
        model: Model::CLAUDE_OPUS_5_6,
    );
} catch (\Anthropic\Core\Exceptions\APIConnectionException $e) {
    $cause = $e->getPrevious(); // underlying exception or null
}
```